**Who is behind a project's activity**

An enablement lead at an insurance company sees that a Claude chat project for claims handling is busy, but she cannot tell whether one person or many generate the messages. She has been asking around in person.

The `group_by[]` parameter of the Claude API's Get Chat Project Usage endpoint breaks projects out per member with `group_by[]=user_id`, or per RBAC (role-based access control) group with `group_by[]=rbac_group_id`. It accepts at most 100 entries, and an unsupported dimension returns 400. Grouped rows carry the requested dimension values as additional fields, so each row here includes `user_id`. They paginate through the `next_page` cursor just as ungrouped responses do. Her organization needs a Claude Enterprise plan and an API key with the `read:analytics` scope.

```bash
curl -G https://api.anthropic.com/v1/organizations/analytics/apps/chat/projects \
    -H "Authorization: Bearer $ANTHROPIC_API_KEY" \
    -d 'date=2026-05-12' \
    --data-urlencode 'group_by[]=user_id'
```